# Configuration review: a proposed "Engineering Lead" role on Claude Enterprise

**Proposal.** A new custom role for a Claude Enterprise organization grants Claude Code, sets Analytics to "Can view," sets Identity & Access to "Can manage," and asks for edit rights on a single Billing page. The author plans to leave the other tabs untouched.

**Identity & Access: change to "No access."** A role with this area set to Manage can create and edit groups and roles, and that includes its own definition. Engineering leads holding it could expand their own access. The permission should be reserved for trusted security and IT administrators.

**Billing, one page only: not possible.** Each admin area takes one of three levels: "No access," which removes the area from the member's organization settings; "Can view," which is read-only; or "Can manage," which is full read and write and includes view. The level covers the entire area, and single pages or settings cannot be carved out.

**Analytics at "Can view": approved.** Leads get read-only access to the whole area.

**Remaining areas: state them.** The Permissions tab, located between Capabilities and Connectors, has seven entries: Identity & Access, Billing, Analytics, Privacy, User Management, Libraries and Directory. The proposal is silent on the last four.

**Untouched tabs: review before saving.** Default settings for new roles are permissive. Whenever a role is created or modified, its settings should be confirmed tab by tab so that it does not grant permissions nobody intended.